After reading a long analysis of a proposed field technician, an employment lawyer at a utility wants a short set of choices for what to do now. The `worker-classification` skill in the employment-legal plugin of Anthropic's claude-for-legal repository tells Claude to finish with exactly that: the next-steps decision tree defined in the `## Outputs` section of the plugin's CLAUDE.md configuration file.

Five default branches exist: draft the X, escalate, get more facts, watch and wait, and something else. The skill calls these "a starting point, not a lock-in" and directs Claude to customize the options to what it has just produced. Claude does not choose among the branches. In the skill's words, "The tree is the output; the lawyer picks," so the decision about the technician stays with her.